**Encryption keys on the Data and privacy page in claude.ai**

**Encryption keys**, found on the Data and privacy page under **Organization settings** in claude.ai, is where Claude Enterprise adds a customer-managed encryption key (CMEK). After you submit the key, a check runs for up to 30 seconds. Success is reported as **Encryption key configured.**, and failure as **The encryption key couldn't be added.** Data written from that point on is protected by the key.